Options offered by the AskUserQuestion tool have a `preview` field, and its content can be formatted as Markdown or as HTML. Version 0.2.69 of the Claude Agent SDK for TypeScript brought `preview` and the `annotations` output into the public SDK types and made the format configurable. The choice between `'markdown'` and `'html'` is made with the option `toolConfig.askUserQuestion.previewFormat`.

```ts
toolConfig: { askUserQuestion: { previewFormat: 'markdown' } }
```